**Reading more from baseline runs**

Before trying other models, the maker of a Claude-based meal-planning agent budgets for two batches of eval runs: one to learn how much results vary between identical runs, and another to profile how the agent spends its tokens.

The second batch is unnecessary. In a cost-reduction search on the Claude API, repeat runs of the unchanged configuration set the noise bar, which is the size a score or cost delta must reach to be believed. Those same baseline repeats supply the round-0 diagnostic for the model×effort walk, the step that compares combinations of Claude model and effort level. While measuring the bar, he opens the transcripts of those runs and reads out two quantities: output-token share and turns per task. One set of runs then serves both purposes.